The approval flow of the review-reputation skill, in Anthropic's Small Business plugin, shows each draft reply alongside the review it answers so that the owner judges them together. Its template gives star rating, platform, date, reviewer and review text, then the draft and a closing question:

```
★☆☆☆☆  Google · Jul 12 · Dana R.
"Waited nine days for a part and had to call three times to get an update."

Draft reply:
  Nine days for a blower motor is too long, and you shouldn't have had to
  chase us for updates. We've changed how we order parts so this doesn't
  repeat. Call me directly at 555-0142 and I'll make the wait right. — Ray

Post this, edit it, or skip it?
```